**Q: Can I see which files and repos are attached to my Managed Agents session, and where they're mounted?**

Yes. Retrieve the session with the Claude API's beta Get Session endpoint (`GET /v1/sessions/{session_id}`) and read its `resources` array. Each entry in the example response has an ID starting with `sesrsc_`, a `type` and a `mount_path`.

Two resource types appear there. The `file` resource points to a `file_id` (`file_011CNha8iCJcU1wXNR6q4V8w`) and is mounted at `/uploads/receipt.pdf`. The `github_repository` resource has a `url` (`https://github.com/example-org/example-repo`), is mounted at `/workspace/example-repo`, and records what is checked out:

```json
"checkout": {
  "name": "main",
  "type": "branch"
}
```

Both entries also include `created_at` and `updated_at` timestamps.